Priority Tier covers advisor calls only when the organization holds a commitment on the advisor model itself. In the Claude API's beta advisor tool, one request involves two models: the executor that does the task and the advisor it consults. Priority Tier treats the two separately. A commitment on the executor model does not carry over, so an organization needs a commitment on the advisor model as well before the consultations run at that tier.